**Q: When my Agent SDK app loads CLAUDE.md, is the file just pasted in as background reading, or does Claude Code tell Claude how much weight to give it?**

Claude Code frames it. The CLAUDE.md files that your `settingSources` option loads are added to the conversation as a system reminder, which is a context message from Claude Code rather than part of the system prompt. In front of those files, Claude Code places a line telling Claude that the instructions override default behavior.

So the content isn't presented as neutral reference material. It arrives labeled as instructions that take precedence over the defaults. The system prompt itself stays unchanged by CLAUDE.md, because the file content and its introductory line are both injected into the conversation.